Without device management, an organization can still keep personal and outside accounts away from Claude Desktop. The block begins on a computer login at the next app start after someone uses Claude Desktop there while signed in to the organization, and personal devices get it too. Whoever sits at the device can remove it, so an organization that must enforce sign-in deploys the `forceLoginOrgUUID` key by device management. The removable block comes from the Enterprise Admin Console switch **Block other accounts after a member signs in**.